Eval audit findings are the issues turned up when an evaluation suite for a Claude API application is checked for soundness. The checks that produce them are declarative, but the findings are best presented to the human as observations and suggestions, not verdicts. The reason is context: the person who wrote the eval almost always knows something that justifies choices an outside reviewer would flag.